`partner-built/zoom-plugin/skills/rtms/references/connection.md` is the RTMS connection reference in the Zoom Plugin, a partner-built Claude plugin kept in Anthropic's `knowledge-work-plugins` GitHub repository. The plugin is meant for planning, building and debugging Zoom integrations. This file documents the WebSocket connection protocol for Zoom RTMS, the interface through which an app receives audio, video, screen share, transcript and chat data. It covers the connection flow, signature generation, message types, heartbeats and reconnection.